**Moving from the Claude API to Amazon Bedrock. `claude-sonnet-5` carries over unchanged, right?**

No, Amazon Bedrock uses prefixed model IDs for Claude Sonnet 5, and there are two of them:

| Platform | Model ID |
| :-- | :-- |
| Amazon Bedrock | `anthropic.claude-sonnet-5` |
| Amazon Bedrock (bedrock-runtime) | `global.anthropic.claude-sonnet-5` |

The plain `claude-sonnet-5` ID that you use on the Claude API applies on Microsoft Foundry, on Claude Platform on AWS, and on both Claude Models on Google Cloud offerings (Google managed and Anthropic managed). Check which AWS product you are actually adopting: Claude Platform on AWS keeps the unprefixed ID, while the two Amazon Bedrock options need the strings in the table.